**Control Plane plugin: which databases can it add? Custom domains?**

The Control Plane plugin's listing on the Claude marketplace names five databases that can be added to an app: PostgreSQL, MySQL, MariaDB, MongoDB, and Redis. Custom domains are supported as well, so you can give an app a domain of your own. The listing also says you can let an app autoscale. Among the plugin's listed tools, `add_database` and `create_domain` carry names that match the database and domain features.